**I want our pipeline to catch a federation rule being switched on in a workspace we never declared. Which command shows that?**

Run this one, and run it before any apply:

```bash
terraform plan -refresh-only
```

When someone enables a federation rule in an additional workspace outside Terraform, the Anthropic Terraform provider does nothing about it, and the rule stays enabled there. A plain `terraform plan` reports no changes. The refresh-only plan shows the added workspace in the rule's `workspace_ids` attribute, but only for a while: the next `terraform apply` saves the new list in state, and no plan after that shows the change. The Compliance API records the change and who made it, so check there if an apply already ran. While `applies_to_all_workspaces` is `true`, such a change only edits the list.